`anthropic.CodeExecutionToolResultBlock` carries code execution output in the Anthropic Go SDK, and what it makes readable depends on `b.Content.Type`. The type `"code_execution_result"` gives `Stdout` and `ReturnCode`. The type `"encrypted_code_execution_result"` offers no readable stdout, though `ReturnCode` and `Stderr` remain available. Any remaining type is an error, reported in `ErrorCode`.

```go
case anthropic.CodeExecutionToolResultBlock:
    switch b.Content.Type {
    case "code_execution_result":
        fmt.Println("stdout:", b.Content.Stdout, "exit:", b.Content.ReturnCode)
    case "encrypted_code_execution_result":
        fmt.Println("encrypted output, exit:", b.Content.ReturnCode, "stderr:", b.Content.Stderr)
    default:
        fmt.Println("error:", b.Content.ErrorCode)
    }
```